**Code review: an organization admin tool using anthropic-sdk-go**

The submitted change uses the Anthropic Go SDK to act on spend limit increase requests and on RBAC (role-based access control) groups:

```go
var result *anthropic.SpendLimitIncreaseRequest
if ok {
	result, err = client.Organization.SpendLimits.IncreaseRequests.Approve(ctx, requestID, approveBody)
} else {
	result, err = client.Organization.SpendLimits.IncreaseRequests.Deny(ctx, requestID, denyBody)
}

removed, err := client.Organization.RBACGroups.Members.Remove(ctx, groupID, removeBody)

var g *anthropic.RBACGroup
g, err = client.Organization.RBACGroups.Delete(ctx, groupID)
```

**Comment 1: the two branches cannot share `result`.** `Deny` fits the variable, since it takes `anthropic.OrganizationSpendLimitIncreaseRequestDenyParams`, POSTs to /v1/organizations/spend_limit_increase_requests/{spend_limit_increase_request_id}/deny and returns `*anthropic.SpendLimitIncreaseRequest`. `Approve` does not fit. It takes `anthropic.OrganizationSpendLimitIncreaseRequestApproveParams`, POSTs to the sibling path ending in `/approve`, and returns its own type, `*anthropic.OrganizationSpendLimitIncreaseRequestApproveResponse`. Give it a separate variable.

**Comment 2: `Remove` has the wrong ID.** Both IDs are strings, so the compiler accepts `groupID` here. The positional argument of `Members.Remove` is the user ID, though. The group ID goes in that slot only for `Members.List` and `Members.Add`. The route is DELETE /v1/organizations/rbac_groups/{rbac_group_id}/members/{user_id}, the last argument is an `anthropic.OrganizationRBACGroupMemberRemoveParams`, and the result is `*anthropic.DeletedRBACGroupMember`.

**Comment 3: `Delete` does not return an `*anthropic.RBACGroup`.** Three methods address /v1/organizations/rbac_groups/{rbac_group_id}. `Get(ctx, rbacGroupID)` with GET and `Update(ctx, rbacGroupID, anthropic.OrganizationRBACGroupUpdateParams)` with POST both return `*anthropic.RBACGroup`. The DELETE call returns `*anthropic.DeletedRBACGroup`.

Suggested lines:

```go
approved, err := client.Organization.SpendLimits.IncreaseRequests.Approve(ctx, requestID, approveBody)
removed, err := client.Organization.RBACGroups.Members.Remove(ctx, userID, removeBody)
deleted, err := client.Organization.RBACGroups.Delete(ctx, groupID)
```